The "Attach any key" step of turning on Enterprise Frontier Safeguards (EFS) applies only when the customer uses a key. In a workspace already linked to that customer's user profile, the platform may include the key in the Claude Admin API request that attaches the bucket, or attach it in a later request. Either way, the workspace should carry no traffic, test requests included, until the key is attached.